# How to appeal a decision on your plugin in Anthropic's directory

These steps apply to a plugin submitted from a GitHub repository to Anthropic's directory, when you think the directory decided wrongly.

## 1. Identify the decision

The directory makes two decisions that can be appealed. A refusal blocks one version of the plugin. A rejection blocks the whole submission until you resubmit it.

To tell them apart, look at the plugin's **Review** tab in the developer portal. **Resubmit for review** appears only on a rejected submission, which also says that the version was not approved. A rejection comes either from a reviewer's decision or from a failed security scan on a plugin that has never been published. Don't select **Resubmit for review** or edit the plugin if you plan to appeal a rejection, since either action closes off the appeal.

## 2. Confirm that you can appeal

* You need to be a member who can edit the plugin.
* A decision can be appealed only once.
* If a deadline applies, it appears on the plugin's page.

## 3. Send the appeal

1. Go to the developer portal at claude.ai/directory/manage.
2. Open the plugin from **Submissions**.
3. Select **Appeal this decision**.
4. Say why the decision should change, and write your statement.
5. Select **Send appeal**.

## 4. Follow the case

Replies show on the appeal's case page, so check there for Anthropic's answer.

## If there is no appeal option

The plugin's page doesn't always offer an appeal. In that situation, contact Anthropic about the submission.